How much of `installed_plugins.json` is unreadable decides which wording Claude Code prints. A single plugin install record that the running version can't parse produces `holds a record under "<id>"`. More than one such record changes the phrase to `holds records under`. If the entire file declares a format unknown to this version, the message becomes `installed_plugins.json is in a format (version <N>) that this version of Claude Code does not know`.